**Claude Code sign-in length for Claude Desktop SSH sessions**

The Claude Code sign-in that Claude Desktop can make on a remote machine, for users with a Claude account, lasts up to 30 days. If the organization's session length is shorter than that, the shorter length applies. A second sign-in can also be in play: an SSH session, which runs Claude Code on the remote machine, can run on the separate sign-in of Desktop's **Code** tab. That one lasts up to 30 days regardless of the organization's session length.